An hour spent checking an LLM eval before trusting it routinely saves days of pursuing differences between models that are not real. The reason given is that when an eval result is highly surprising, the cause is usually a bug in the eval itself and not a property of the model. This is the position of the Phase 1 audit guide, `audit.md`, in the eval-audit-and-sweep skill from Anthropic's "Picking the Right Model" workshop.